The perpetuity growth method is the terminal value approach that the dcf-model skill in Anthropic's anthropics/financial-services repository marks as preferred. It grows the final projected year's free cash flow (FCF) by the terminal growth rate, then divides by the gap between the weighted average cost of capital (WACC) and that rate. The skill attaches a critical constraint: terminal growth must stay below WACC.

```
Terminal FCF = Final Year FCF × (1 + Terminal Growth Rate)
Terminal Value = Terminal FCF / (WACC - Terminal Growth Rate)

Critical Constraint: Terminal Growth < WACC (otherwise infinite value)
```